**TypeScript, Claude Agent SDK. My `PreToolUse` hook returns a rewritten command and the change is never applied. What's the right shape?**

Check where `updatedInput` sits. The modified tool input belongs inside `hookSpecificOutput`, not at the top level of the object your callback returns. `hookSpecificOutput` also needs `hookEventName`, which identifies the hook type that the output is for. This is the working pattern:

```typescript
return {
  hookSpecificOutput: {
    hookEventName: "PreToolUse",
    permissionDecision: "allow",
    updatedInput: { command: "new command" }
  }
};
```

Here `"allow"` auto-approves the modified input. Keep in mind that `updatedInput` replaces the whole input, so a real hook also includes the `tool_input` fields it leaves unchanged.